**Releasing money to an agent in stages**

Kwame, a product manager who scripts in Python, wants to fund a market research agent a little at a time: review progress, allow more, and tighten again if it wanders.

A Claude Managed Agents session budget, the enforced spend cap on one session, supports this under the `managed-agents-2026-04-01` beta with `anthropic>=0.121.0`. He can move `max_list_cost` up or down with `sessions.update` as often as he likes. This call sets the cap to $5.00:

```python
client.beta.sessions.update(
    session.id,
    budget={"type": "limit", "max_list_cost": {"currency": "USD", "amount": "500"}},
    betas=["managed-agents-2026-04-01"],
)
```

One rule applies: the new cap must stay above the list cost already consumed. A value at or below it is rejected with a 400 error stating that `budget.max_list_cost` must be greater than the session's consumed list cost. Removing the cap with `budget=None` is different, because it is a one-way door and the session cannot be budgeted again.